**Side by side: who does each provisioning step for an MCP tunnel**

An MCP tunnel on Claude Platform (research preview, available on request) can receive its credentials in two ways. The work is similar in both, and the difference is whether a person or the setup component performs it. The setup component is the `setup` binary that ships in the `mcp-proxy` image.

| | Programmatic flow | Manual flow |
| --- | --- | --- |
| Getting the tunnel token | Setup component fetches it | You copy it from the Claude Console |
| Making the CA and server certificate | Setup component generates them locally | You generate them, for example with `openssl` |
| Registering the CA | Setup component registers it with Anthropic | You register it in the Console |
| Setup component | Runs alongside the stack | Does not run |
| Helm chart name | Managed mode | External mode |
| `setup.enabled` | `true` (default) | `false` |
| Tab in the deploy guides | With programmatic access | Without programmatic access |

The programmatic column has an entry condition. The setup component signs in to the Tunnels API with Workload Identity Federation, so you need a federation rule scoped `workspace:manage_tunnels`. In return, no long-lived secret passes through anyone's hands. Helm runs the component as the setup Job, a pre-install hook, while Compose offers it as the `setup` service in a profile. The same binary provides `renew-cert`.

The manual column has one more task: you hand the token and certificate to the tunnel stack (the proxy and cloudflared containers) as secrets. Because Managed mode is the Helm default, a manual deployment has to opt out:

```yaml
setup:
  enabled: false
```